**`Listhistoricalengagementlogs` and `ListhistoricalZoomphonetozcccalljourneydata`**

`Listhistoricalengagementlogs` and `ListhistoricalZoomphonetozcccalljourneydata` are the operation IDs of the two historical log endpoints in the Reports V2 (CX Analytics) tag of the Zoom Contact Center API. The first lists historical engagement log data. The second lists historical Zoom Phone to Contact Center call journey data. The partner-built Zoom plugin in anthropics/knowledge-work-plugins gives their paths in the same order:

```
GET /contact_center/analytics/log/historical/engagement
GET /contact_center/analytics/log/historical/journey
```